The director of a nonprofit that coaches first-time shop owners wonders why an AI company would spend effort on groups like hers, and which part of the company does that work. Anthropic addressed both questions when it announced the fall release of Claude for Small Business. The company says it believes AI adoption among small businesses could have significant public benefit through economic growth and employment. It gives that belief as the reason its Beneficial Deployments team works with organizations that support small business owners and entrepreneurs. The benefit is stated as something that could happen, and the view is Anthropic's own. The partnerships it named in this area were with Goldman Sachs 10,000 Small Businesses, IncuVersity from The DO, and Echoing Green.